**Can Claude Desktop on a third-party deployment actually touch files on my laptop, or do I have to paste everything into the chat?**

You don't need to paste anything. Claude Desktop on third-party (3P) works directly with the files on your computer, the same way standard Claude Desktop does. You attach one or more workspace folders to a session, which are the folders you choose to give the agent. Inside those folders the agent can read existing files, create new ones, and modify what is there. It can also run code against those files, and that code runs inside the sandbox VM. Which folders you can attach may be limited by your administrator through the `allowedWorkspaceFolders` setting in the managed configuration.